Which models and platforms can run an agent that operates on-screen software? The lead developer at a ticket-resale marketplace needs the answer, since her company's Claude workloads run on Google Cloud and the planned agent must handle both venue websites and a desktop inventory program.

Two toolsets cover the job: computer use (`computer_toolset_20260801`) for the desktop and browser use (`browser_toolset_20260801`) for a browser that the application hosts. On August 19, 2026, both became available on the Claude API for Claude Fable 5, Claude Mythos 5, Claude Opus 5, Claude Sonnet 5, and Claude Opus 4.8. On August 20, 2026, they reached Google Cloud for those same five models.

Requests on Google Cloud use the same `tools` entries as on the Claude API. She can pick any of the five models and write the tool entries once for both platforms.